`content_block_start` is the first event of a tool call in a streamed Messages API response. Its `content_block` field holds four things: the type `tool_use`, the call's `id`, the tool's `name`, and an `input` that is still empty.

```json
{"type": "content_block_start", "index": 0,
 "content_block": {"type": "tool_use", "id": "toolu_01",
                   "name": "lookup_project_status", "input": {}}}
```

The actual input for the tool comes afterward, in `content_block_delta` events.